An equity research associate runs the command for turning a slide template into a reusable skill, then realizes he never said which file to use. The ppt-template command in the financial-analysis plugin of Anthropic's anthropics/financial-services repository covers this case in its first step. When no template file has been provided, it tells Claude to ask for one with this request: "Please provide the path to your PowerPoint template file (.pptx or .potx)".

The associate then has to choose the right file. According to the command, the template should contain the slide layouts and branding he wants to use, since the new skill is generated from an analysis of that file. He replies with the path to his team's branded .pptx or .potx, and the remaining steps can proceed.